Gabriel leads a small fintech team and watches spending closely. A developer's cloud review of pull request 1234 was turned away over GitHub access, and Gabriel asks whether the attempt cost anything.

It did not. The developer used ultrareview in Claude Code, which reviews a pull request through either of these forms:

```text
/code-review ultra <PR#>
claude ultrareview <PR#>
```

Ultrareview clones the repository in the cloud using the GitHub account connected to the developer's Claude account. Before creating the cloud session, Claude Code asks the server whether that account can reach the PR's repository. If no account is connected, the connection expired, or the account can't read the repository, the cloud clone would fail, so Claude Code refuses the launch. A refused launch doesn't spend a free run or bill usage credits. Before v2.1.248, Claude Code didn't make this check before launch.